Does Claude Platform on AWS support having a refused request rescued by a second model on the server? Anthropic's docs do not list the beta `fallbacks` parameter for that platform. Three other platforms, namely Microsoft Foundry, Amazon Bedrock and Vertex AI, do not offer the parameter at all. A TypeScript application on any of the four gets refusal fallback from the client side instead, by registering `betaRefusalFallbackMiddleware` on its SDK client in place of sending `fallbacks` with the request.